F1 score, consistency, structure, speed and bias/fairness are valid ways to evaluate a classifier, yet that list was graded wrong in the Claude Cookbook guide "Retrieval augmented generation" (July 2, 2024). The expected answer was narrower, naming 95th percentile response time and average cost per classification. The Claude 3.5 Sonnet judge called the listed metrics potentially useful but not the ones in the reference. Offering plausible general content in place of the documented specifics was a failure mode of the guide's basic RAG pipeline, which used Claude 3 Haiku for generation in the recorded run.